A finance director named Tomas asks an AI assistant about his company's data and is uneasy about the replies. He wants answers that rest on what the organization has actually catalogued and governs.

Informatica Catalog Discovery, a plugin in the Claude marketplace, addresses this concern in its listing. The listing says that its MCP server "enables LLMs to ground their responses in governed, accurate enterprise data context." An LLM is a large language model. The listing ties the grounding to what the server lets AI agents do in Cloud Data Governance and Catalog (CDGC): search the catalog, retrieve comprehensive asset metadata, and understand relationships between data assets. Tomas should read this as the listing's own claim, since the same page notes that Anthropic cannot verify that a developer's tools will work as intended.